Surf-trip planners using a new app see the agent's sentences arrive smoothly, then a quiet stretch while it looks up tide tables. The developer built a side panel meant to fill in the lookup's arguments and results letter by letter, and the panel stays empty.

The live text comes from event deltas, a beta feature of Claude Managed Agents (header `managed-agents-2026-04-01`). These previews cover assistant text only, on the thread that the connection is reading. Tool use, tool results, and MCP results are never previewed, so no `event_delta` will ever carry the tide lookup's input or output.

No setting changes this: `event_deltas[]` accepts only `agent.message` and `agent.thinking`, and any other value returns a 400. The app should keep the typing effect for the agent's prose and stop feeding the side panel from preview events, since they hold no tool activity.